**The Pydantic pattern for structured outputs in the Python Claude Agent SDK**

The Pydantic pattern describes the JSON an agent must return as `BaseModel` classes, which can nest: `FeaturePlan` below holds `steps: list[Step]`. Calling `FeaturePlan.model_json_schema()` generates the JSON Schema. That schema goes into the `output_format` argument of `ClaudeAgentOptions` next to `"type": "json_schema"`, and the options object is passed as `options` to `query()`, imported from `claude_agent_sdk`.

```python
import asyncio
from pydantic import BaseModel
from claude_agent_sdk import query, ClaudeAgentOptions, ResultMessage


class Step(BaseModel):
    step_number: int
    description: str


class FeaturePlan(BaseModel):
    feature_name: str
    steps: list[Step]


async def main():
    try:
        async for message in query(
            prompt="Plan how to add dark mode support to a React app.",
            options=ClaudeAgentOptions(
                output_format={
                    "type": "json_schema",
                    "schema": FeaturePlan.model_json_schema(),
                }
            ),
        ):
            if (
                isinstance(message, ResultMessage)
                and not message.is_error
                and message.structured_output
            ):
                print(message.structured_output)
    except Exception as error:
        print(f"Session ended with an error: {error}")


asyncio.run(main())
```